Webhook coverage in Claude Managed Agents spans sessions, vaults, vault credentials, agents, deployments, deployment runs, environments and memory stores, yet it stops short of certain smaller objects. A design that waits for a POST about one of them will wait indefinitely, whatever types the endpoint subscribes to. The silent objects are individual memories, memory versions, and the self-hosted work items of an environment. For per-memory changes, polling the memory-versions endpoints takes the place of a webhook.